# Decision guide: `claude mcp add --web` or `claude mcp add --transport http`

Claude Code offers two ways to add a remote MCP (Model Context Protocol) server, and they differ in where the server is recorded.

| Question | `--web` | `--transport http` |
| :- | :- | :- |
| Where does the server live? | On your claude.ai account, as a connector | In your Claude Code configuration |
| Is the Claude Code configuration changed? | No | Yes |
| Can you set a scope, headers, or OAuth options? | No | Yes |

**Choose `--web`** when you want the server on your claude.ai account. The form is a name you pick and then an `https://` address, quoted if it includes `?` or `&`:

```bash
claude mcp add --web <name> <url>
```

This route has prerequisites. Claude Code must be logged in through claude.ai, and the version must be at least v2.1.330 for Pro, Max, or Ultra plans, or at least v2.1.332 for Team or Enterprise plans.

**Choose `claude mcp add --transport http`** when the server should be part of your Claude Code configuration, or when you need control over scope, headers, or OAuth settings.

**Think about removal before you choose.** Because a connector belongs to the claude.ai account, `claude mcp remove` can't delete it. Two separate actions are available, depending on your goal:

- To take the connector off your account, go to claude.ai/customize/connectors.
- To keep it on the account but stop using it in Claude Code, disable the claude.ai connector in Claude Code.

A developer who needs a custom header on requests to a server should therefore use `--transport http`. Someone on a Max plan with v2.1.330 who wants Notion as an account connector should use `--web`.